A developer on a museum's audio-guide app keeps a table of every Claude feature the app uses, with a column for data-retention status. She is about to add answers that point visitors to the catalog passage behind each statement, and the new row has an empty cell.

The feature she is adding is citations on the Claude API, which returns the exact passages from supplied documents that support Claude's claims. Citations is eligible for zero data retention, abbreviated ZDR. That eligibility carries a condition: restrictions apply to Covered Models. An accurate table entry therefore has two parts, "ZDR eligible" and "restricted for Covered Models," and she should check whether the model her app calls is a Covered Model. Enabling the feature itself means setting `citations.enabled=true` on each catalog document in the request.